**Handling both manuals and photos in a support tool**

*Hello! I'm building a repair helper in Rust. Users sometimes upload a PDF manual and sometimes a photo of the broken part. Everything goes through the Claude Files API and I end up with an ID. Is there one generic "file" block I can drop that ID into?*

Pick the block according to what kind of file the ID stands for. The Anthropic Rust SDK refers to an uploaded file through a constructor named `from_file_id`, which is available on two content block types:

- The PDF manual is a document, so it uses `DocumentBlockParam::from_file_id`.
- The photo is an image, so it uses `ImageBlockParam::from_file_id`.

Your code therefore needs to know which type each upload was and branch on that. Here is the document case, where `file` is the object returned by `client.files().upload(upload).await?`:

```rust
let question = MessageParam::user([
    DocumentBlockParam::from_file_id(&file.id).into(),
    ContentBlockParam::text("Summarize this report."),
]);
```